An online store's catalog team wants Claude to plan a long list of checks across its import scripts, but does not want every check launched at the same moment.

The orchestration-mode example for the Claude API, in which a main agent hands subtasks to parallel subagents through a custom `Workflow` tool, uses two separate limits. `MAX_TOTAL_SUBTASKS` caps how many prompts one Workflow call may queue. `MAX_CONCURRENT`, set to 10 in the Python version, caps how many are in flight at once. Keeping them apart lets the main agent plan a large backlog without starting all of it.

```python
MAX_CONCURRENT = 10
subtasks = all_subtasks[:MAX_TOTAL_SUBTASKS]
```

Accepted prompts pass through the journal, a local JSON file of saved results keyed by prompt hash, so completed ones are reused. The PHP port runs subtasks sequentially and ignores `MAX_CONCURRENT`. Both limits are application constants, and fan-out multiplies token usage.